**Why Anthropic does not rely on human approval alone to secure agents**

An AI agent becomes a security question once it holds real access. On the page for its webinar "How Anthropic secures its agents," Anthropic names three things that such access requires planning for. They are overreach, hijacking and misuse.

One possible response is to have a person approve what the agent does. Anthropic's position is that human approval alone won't catch all of these cases. The company therefore says it begins from what it calls "a harder assumption," stated in five words: "any single layer can fail."

The webinar's advice on containment fits that assumption. Under the heading "Contain the blast radius," where the blast radius is the reach of the damage an agent could do, it recommends three controls:

- **Sandboxes**, isolated environments in which the agent runs.
- **Egress allowlists**, which name the outbound destinations that are permitted.
- **Single-purpose agent identities**, under which an agent's identity serves one job.

The page gives these controls one purpose, which is to limit what an agent can do whatever it is told. The limit is meant to hold regardless of the instructions that reach the agent.